Adding up four weekly figures, a sales operations analyst named Kofi gets a bigger number than the monthly total, and he suspects a bug. According to the manager-report skill in the Common Room plugin, this can be expected behavior.

The `records` metric, a count of distinct records, counts a record once per rep per period. If a rep works the same contact in two different weeks, that contact appears in both weekly rows but only once for that rep across the whole window. Weekly rows can therefore sum to more than the total for the window.

Team totals have a related property. They add per-rep values, so a contact that two reps worked counts twice. Kofi should take the monthly figure from a query over the whole window, and should not read a team total as a count of unique contacts.